**Naming the data source in financial prompts to Claude**

Daloopa and Kensho/S&P Global are data sources that Claude can draw on through financial integrations, and your prompt should name the specific one to use. Daloopa focuses on SEC filings and fundamentals, while Kensho offers S&P Global market data and business relationships. A prompt that opens with "Using Daloopa, retrieve Microsoft's (MSFT) revenue" tells Claude which integration to pull from.